Lena's team runs a due-diligence agent in stages. Their home-made handoff file holds conclusions only, so the next stage cannot tell which documents were already read or whether the earlier work finished.

The Claude API's memory tool (`memory_20250818`) lets Claude write its own notes as files under `/memories`, stored by Lena's application. In the Claude Cookbook context engineering notebook (March 20, 2026), the agent was told to save findings for a follow-up session, and its file began this way:

```
# Comparative Notes: Four Model Organisms in Aging Research
## Source files read: /research/celegans_review.md, mouse_review.md, killifish_review.md, yeast_review.md
## Session status: COMPLETE — all four reviews read, notes synthesised
```

Structured per-organism sections followed, starting with C. elegans and its lifespan. A later session opening such a file sees both the coverage and the findings. This layout came from one recorded run, and it gives Lena a pattern to compare her handoff file against.